`agent.thread_context_compacted` reports that a thread's context in a Claude Managed Agents (beta) session was compacted. Its location matters for dynamic workflows, the plans an agent writes for workflow runs. When the event occurs on the primary thread, the agent may no longer hold the workflow that it started a run with. Because printing a workflow depends on the agent's own context, a later request can come back without it. The loss is possible and not certain; if it happens, work from the run's events and threads.